**What a Bedrock session listing tells you about each session**

To identify a Claude Managed Agents session in an Amazon Bedrock listing, read `id`, `title`, `resource_arn` and `type`, which is `"session"`. Its origin shows in `agent` and `created_by_me`. Timing comes from `created_at`, `updated_at` and `archived_at`, while `status` gives the current state. Attached memory stores appear under `resources`, and cumulative token counts under `usage`. Together these twelve fields make up one element of the `data` array in a response from the beta List Sessions (Amazon Bedrock) endpoint, `GET /anthropic/v1/sessions`.